**Our support bot unlocks `search_tickets` only after triage. Right now I rebuild the `tools` array at that point. Better way?**

Rebuilding `tools` can invalidate earlier thinking on Claude models with preserved thinking. Since you know every tool from the start, declare them all on the first Claude API request, and set `defer_loading: true` on those you offer later. After triage, name the tool in a system message:

```json
{
  "role": "system",
  "content": [
    {
      "type": "tool_addition",
      "tool": { "type": "tool_reference", "name": "search_tickets" }
    }
  ]
}
```

A `tool_removal` block in a system message takes a tool away. Send either beta header, `inline-tools-2026-09-15` or `mid-conversation-tool-changes-2026-07-01`; platform support differs by header. Keep at least one tool non-deferred.